**What tools come with the NetDocuments plugin**

A knowledge manager is writing a short training note for colleagues who will start using Claude alongside the organization's NetDocuments files. Her question is simple: which tools does the add-on provide, and what are they called?

The NetDocuments plugin's page in the Claude marketplace lists exactly two tools:

- `search`
- `fetch`

The two names line up with the listing's description of the plugin, which says users can "Search and retrieve documents from your NetDocuments repository directly from Claude." Searching finds documents in the repository, the organization's store of files in NetDocuments, and retrieving brings a document back.

For her note, she can record that the NetDocuments plugin offers `search` and `fetch` and point colleagues to claude.com/marketplace/plugins/netdocuments, where the "Add to Claude" link appears.